When a Zoom Team Chat app uses the OAuth code flow, it needs a callback URL for installs and auth. The place to look for that URL is the OAuth redirect/allow list in Zoom Marketplace. According to the Team Chat environment variable reference in the Zoom plugin, a partner-built plugin in Anthropic's knowledge-work-plugins repository, the standard `.env` key that stores this callback URL is `ZOOM_REDIRECT_URI`.